Webhook providers and some other senders of events count a slow response as a failure. For that reason, Anthropic recommends that an always-on agent's incoming events be acknowledged fast, with only lightweight checks at the point of arrival. Heavier verification, for example a check for prompt injection, belongs later, in the run, when the agent is doing its task. In "Building always-on agents," this best practice applies to the handler, the part of the event inbox that writes events to the durable list.